An auditor holding a copy of a file can check whether it is the one a Claude export event refers to, even though the Compliance API never records the file's contents. Hash the copy with SHA-256, write the result as lowercase hex, and compare it with the digest on the `claude_file_exported` activity. That digest is `file_sha256`, which is filled in for connector exports as long as the organization does not have a customer-managed key.